**Q: `DeploymentNotFound` from Claude Code on Microsoft Foundry. Meaning?**

That error can mean the model name Claude Code sent doesn't match any deployment in your Microsoft Foundry resource. A deployment is what you create in Foundry for each Claude model, and you choose its name. The Claude Code CLI expects those deployment names in its model variables, such as `ANTHROPIC_DEFAULT_OPUS_MODEL` for an Opus model.

Compare the names in your variables with the deployments in your resource. For a deployment named after its model ID, `claude-opus-4-8`, the setting is:

```bash
export ANTHROPIC_DEFAULT_OPUS_MODEL='claude-opus-4-8'
```

To clear the error, set or pin your model to the name of a deployment that exists, or create the missing deployment.